Every skill in Claude Managed Agents (beta) is used the same way, wherever it came from. A skill is a file-based package of domain expertise, and it may be one of Anthropic's pre-built document skills, a custom skill uploaded to the workspace, or a skill loaded from a GitHub repository mounted on the session. In all three cases the agent turns to the skill automatically once it is relevant to the task at hand.